A team about to route traffic to a new Claude model string may want to know which rate limit group, meaning which shared set of limits, will count those requests. The Rate Limits API, part of the Admin API, answers this at the organization level. Send the model ID or alias in the `model` query parameter of `/v1/organizations/rate_limits`, and only the entry containing it comes back. Asking the same way through `/v1/organizations/workspaces/{workspace_id}/rate_limits` isn't possible, since that workspace endpoint takes no `model` parameter.